**Serving an MCP server's tools from your own worker**

A print shop's job-scheduling agent executes its tools on a machine in the back office, on the same network as an MCP server that controls the print queue. The owner's developer would prefer not to set up another networking piece so that Anthropic can reach a server that her worker can already reach.

Claude Managed Agents self-hosted sandboxes (beta) offer an alternative to the MCP tunnel, the feature that controls how Anthropic reaches MCP servers in your network. She can skip the tunnel by wrapping the MCP server as custom tools that her environment worker serves.

The environment worker is the process on her infrastructure that claims sessions from the `self_hosted` environment's queue. Claude runs on Anthropic's side and requests tool calls, and the worker runs each call locally and posts the result back.